**Why does `claude plugin eval --tag smoke ./my-plugin` seem to ignore my plugin path?**

The path got swallowed by `--tag`. In Claude Code's plugin eval command, `--tag`, `--allow-tools`, and `--disallow-tools` each accept a list of values, and `--json` accepts an optional path. Any of those four options will take a target written after it as its own value. In your command, `./my-plugin` was read as a second tag.

Put the target, the argument that says which plugin and cases to run, ahead of all four options:

```bash
claude plugin eval ./my-plugin --tag smoke
claude plugin eval . --json
```